"Keep caution from piling up" is Anthropic's advice for Claude Fable 5.2 agents that request approvals they don't need or that hold routine work. A companion piece of advice, "make reports easy to follow," is for products whose users read final reports or handoffs once a long task is over. A third topic, safeguard refusals, concerns something visible in the response itself: a request to Claude Fable 5.2 that returns `stop_reason: "refusal"`.